**Q: I've been tapping around the Claude app on my iPhone for ten minutes and can't find any way to download my chat history. Am I missing something?**

The option isn't there. A data export can't be run from Claude for iOS, and the same is true of Claude for Android. Switch to the Claude web app or Claude Desktop, open Settings > Privacy, and click "Export data". For an individual Claude user, that starts an export of your user information and chat history. When processing finishes, a download link arrives by email.